An event-planning startup has run its venue-scouting agent for six months and now wants an automated look for risky behavior. The developer hopes that the first pass will comb the entire history, and she plans to write a scheduler for the later ones.

Risk detection in self-hosted Claude Managed Agents handles the scheduling itself. The first check starts when an administrator turns the feature on. After that a check runs daily, by default at 6:00 AM UTC, and only one check runs at a time.

The coverage is narrower than she hopes. A check looks at sessions from the last 28 days, so the older five months are out of range. It includes only the agents that were selected, which an administrator chooses, and it skips very large sessions. The venue-scouting agent must be among the selected agents before its sessions are covered.